A customer support lead sees worrying messages in an on-call channel and needs to know whether an incident has actually been opened or is only being discussed. Under the fictional example policy in anthropics/oncall-kit (`examples/run1-webshop/ONCALL.md`), the test is simple: an incident exists when a human declares one. In the example, the declaration is a thread in `#checkout-oncall` that begins with `🔴 INC:`, the format matching the `incidents` binding in `STACK.md`, the file produced by the kit's Discover phase.

The policy lets Claude propose that something deserves an incident, but it never declares one. So if the support lead finds only a suggestion from Claude and no human-started `🔴 INC:` thread, no incident has been declared yet under this policy.